**I have a Claude Desktop config snippet for an MCP server. Do I have to rewrite it in some Claude Code format?**

No rewrite is needed. An `mcpServers` JSON block made for another MCP (Model Context Protocol) client, Claude Desktop included, has the wrapper key and entry shape that Claude Code reads. When you use `claude mcp add-json`, drop the wrapper and pass only the server's inner object. This block:

```json
{"mcpServers":{"example":{"command":"npx","args":["-y","<MCP_SERVER_PACKAGE>"]}}}
```

turns into:

```bash
claude mcp add-json example '{"command":"npx","args":["-y","<MCP_SERVER_PACKAGE>"]}'
```

Two kinds of entry need fixing first. One with a `url` and no `type` needs a `type` added, and a key containing anything besides letters, numbers, hyphens, and underscores needs a different server name.